Six headers on a Claude API response describe the state of the fast mode rate limit, the dedicated limit for `speed: "fast"` requests:

- `anthropic-fast-input-tokens-limit`: maximum fast mode input tokens per minute
- `anthropic-fast-input-tokens-remaining`: input tokens left
- `anthropic-fast-input-tokens-reset`: when the input limit resets
- `anthropic-fast-output-tokens-limit`: maximum fast mode output tokens per minute
- `anthropic-fast-output-tokens-remaining`: output tokens left
- `anthropic-fast-output-tokens-reset`: when the output limit resets

The Rate limits page in the Claude Console also shows an organization's fast mode limits.